An organization that wants to know about artifact creation on a particular day, split by MIME type, can get that breakdown from the Claude API's analytics. The request is `GET /v1/organizations/analytics/artifacts`, and it covers one given day of activity. The beta reference gives this endpoint the name Get Artifact Activity.